An end customer of Claude on Google Cloud's Agent Platform can have a key from their own Google Cloud KMS set for each region of a user profile. The Claude API reports this setting in beta as a control that is either on or off. With a key for one region or more, its `type` reads `enabled`, and with no keys at all it reads `disabled`. This customer-managed encryption key control is the `cmek` field of the `BetaGoogleManagedDataControls` object.